**Does `model_request_failed_error` on the primary thread kill scripts?**

Not for the two causes of `model_request_failed_error` listed on the Managed Agents errors page. In a Claude Managed Agents session (beta) with async tools, both are stops on the primary thread, as opposed to errors at which the server ends the agent's scripts and closes their calls.

The reason is that each cause is an `exhausted` error from a model request, that is, a `session.error` event whose `retry_status` has the type `exhausted`. At that kind of stop on the primary thread, new calls can still run and your next message leaves scripts open. The thread stays `running` while they work, so runtime accrues. To end the scripts, interrupt the agent.